Value measurement for Claude Cowork, where users delegate multi-step tasks to Claude and get deliverables back, rests on three questions. First, what new work is getting done that wasn't feasible before? Second, what business outcome is tied to that new work? Third, where time is being reclaimed, what is it going toward? Administrators should gather the answers through recurring user surveys, and those surveys should be anchored to specific workflows.